**Anthropic-hosted connectors in the Claude Science desktop app**

Anthropic-hosted connectors come from the claude.ai connector directory. When the Claude Science desktop app calls one, the call passes through Anthropic's connector service, just as it does in claude.ai. Local connectors, meaning Featured and custom ones, work differently: their calls to external services go out directly and don't pass through Anthropic.